**A gym chain's trainer bot and its first-choice model**

A fitness chain's virtual trainer remembers months of workouts in one chat per member. It runs on Microsoft Foundry (hosted on Azure), and the developer wants old sessions summarized without delaying replies, ideally on Claude Fable 5.1.

Background compaction provides the summarizing: the compaction request runs while the chat continues, and its block replaces the messages it held. It is a Messages API beta that requires `compact-2026-09-04`. Claude Fable 5.1 isn't an option here, though. Microsoft Foundry (hosted on Azure) lists only seven models, the fewest of any platform: Claude Opus 5.5, Opus 5, Opus 4.8, Sonnet 5.6, Sonnet 5.5, Sonnet 5 and Haiku 5.5. All Fable and Mythos models are missing, as are Opus 5.6, Opus 4.7, Opus 4.6 and Sonnet 4.6. Claude Fable 5.1 is listed on Microsoft Foundry (hosted on Anthropic).